**Validating a Claude Code plugin, and what `--strict` does**

*How do I check my plugin in CI? My job exits with code 1 even though I only see warnings.*

That exit code comes from `--strict`. You validate a Claude Code plugin from the shell like this:

```bash
claude plugin validate --strict ./your-plugin
```

A clean run prints `✔ Validation passed`. With `--strict`, the command also fails with exit code 1 on warnings, such as an unknown manifest field or a missing `version`. Keep the flag in CI and fix whatever it reports.

One exception applies. If you deliberately left `version` out of `plugin.json` so that Claude Code uses the commit SHA in a git-hosted marketplace, drop `--strict`. Otherwise the missing `version` warning will fail your run.